Jun maintains an aging inventory system for a chain of pharmacies. He has a large code migration ahead of him, a queue of small bugs behind it, and a habit of doing nearly all his work at the command line. He would like to hand off some of these jobs without leaving that window. Claude Code fits the request. Anthropic describes Claude Code as an agentic tool with which developers work with Claude directly from their terminal. The working pattern is delegation: the developer hands Claude a task, and the tasks range from code migrations to bug fixes. Both items on Jun's list fall inside that range. Anthropic's AI agents solutions page introduces Claude Code under the heading "Collaborate with Claude on coding tasks."